**The Connectors Directory is an optional catalog**

Claude's Connectors Directory is a catalog, and a connector doesn't have to be listed there to be used. Connectors in the directory and custom connectors, which users add themselves, are built on the same technology. As a result, a user who has a connector's URL can add it to Claude as a custom connector, whether or not that connector appears in the directory. Anthropic hasn't reviewed connectors that carry the Custom label.